# Forum thread: passing notes and memory between Claude agents

**Original post.** My pipeline on the Claude API has a Claude Opus 5.6 coordinator and a Claude Sonnet 5.6 worker, both models with preserved thinking. They share a memory store that several teams write to. How should memory and handoff notes reach each model?

**Accepted answer.** Treat these as separate questions.

For the memory, start by asking whether your user would expect Claude to trust it. If the answer is no, handle it as you would an `AGENTS.md` that other people can edit. Indirect prompt injection is the concern, so the text belongs only in a `tool_result` block, from the first version onward. Keep it out of system messages and out of user message text, and do not put it in `system` when starting new conversations.

You need not wait for Claude to fetch it. After the next user message, your code can append an `assistant` message containing a `tool_use` block and then a `user` message whose `tool_result` block carries the memory text. Or instruct Claude to read it with a tool, leaving the text itself out of that instruction. Either applies at first load and whenever the content changes.

For handoffs, Claude Opus 5.6 might ignore a decision or handoff note that follows tool results. Begin the note with a line introducing it.

**Follow-up.** The worker must return a bare count, and sometimes the count is wrong.

**Reply.** Check the order of your text. When a question asks Claude Sonnet 5.6 for only a number, put the instruction ahead of the question in the user message; otherwise the model might miscalculate.